To show Claude partial output from a long job, such as a test run that is about halfway through, an application on the Claude Messages API sends one more `tool_result` block for the call it already answered as running. The block points back to that call through its `tool_use_id` and keeps the running status:

```json
{"type": "tool_result", "tool_use_id": "toolu_01", "content": "Job 12: 120 of 228 tests done so far. FAILED test_login", "status": "running"}
```

Because it comes after the call's first result, this block is a late result, and because the work has not ended, it is also a running result. Async tools use this combination for progress updates.